**Does the Enterprise Search digest finish with totals? I thought I heard it counts things up at the bottom.**

It does. The last step of the digest skill in Anthropic's Enterprise Search plugin, called Summary Stats, has Claude end each digest with a quick summary. The first line gives the counts of action items, decisions, mentions and doc updates. The second gives the number of sources, meaning connected tools, and the time range covered. The template is:

```
---
[X] action items · [Y] decisions · [Z] mentions · [W] doc updates
Across [N] sources · Covering [time range]
```